**Reading a thread's events in the Go SDK's Bedrock namespace**

Thread events in the beta Bedrock namespace of anthropic-sdk-go can be listed or streamed (`StreamEvents`), but the thread level has no `Send` method. For a paginated listing, the SDK requests GET /v1/sessions/{session_id}/threads/{thread_id}/events and returns a `*pagination.PageCursor` of `anthropic.BetaManagedAgentsBedrockSessionEventUnion`, the same element type that session-level event listings use. Pass the thread ID to `client.Beta.Bedrock.Sessions.Threads.Events.List` to get it.

```go
var params anthropic.BetaBedrockSessionThreadEventListParams
events, err := client.Beta.Bedrock.Sessions.Threads.Events.List(ctx, threadID, params)
```